**Unparseable managed sources block startup**

A managed settings file, drop-in file, MDM plist or HKLM registry value that is present but can't be parsed as a JSON object makes Claude Code refuse to start and print an error naming the source. A valid policy from another admin source doesn't prevent this. The triggers are:

* **Managed settings file or drop-in file**: invalid JSON, or a top level that isn't an object
* **MDM plist**: macOS's `plutil` reports it malformed, or the converted content isn't a JSON object
* **HKLM registry value**: `Settings` isn't a string, is empty, or doesn't hold a JSON object